Standard data retention and human review are the terms under which a promptable offering can serve end customers who aren't eligible for Enterprise Frontier Safeguards (EFS). End customers are your own customers. A promptable offering can provide EFS only to the eligible ones, but that limit doesn't force you to turn the others away. You can still serve them, with standard data retention and human review in place of EFS.